**Q: I'm fairly new to Claude Code plugins. How do I get the Claude Security one installed, and what should I do if Claude Code says it can't find the marketplace?**

A: The Claude Security plugin comes from the official Anthropic marketplace, `claude-plugins-official`. Install it and then reload plugins in the same session:

```
/plugin install claude-security@claude-plugins-official
/reload-plugins
```

If Claude Code reports that the marketplace is not found, add the marketplace first:

```
/plugin marketplace add anthropics/claude-plugins-official
```

After that, retry the install command and follow it with `/reload-plugins`.